# Choosing Chat, Cowork, or Code in Claude Desktop on Claude for Government

Match the job to one of the three ways of working that the Claude Desktop application offers in Claude for Government.

**A quick question or a simple conversation.** Use Chat.

**An Excel workbook or PowerPoint deck to analyze.** Chat can take this as well. Claude opens some attachment types, Excel and PowerPoint among them, by running code inside the sandbox, which is the local virtual machine that Claude Desktop uses for code execution. The capability is called **Advanced file analysis in Chat**, and an agency gets it without having to make Cowork available.

**A longer task across files on the device.** Use Cowork, which works with a local workspace folder. Users may arrive there without picking it: with the **Standard** home, sending a message from the home screen starts a Cowork session, provided the device can run Cowork.

**Software development.** Use Code. Claude can preview an app there when it is served from a local development server.

**A task that needs Claude to operate the screen or a browser.** None of the three modes fits. Computer use, in which Claude sees the screen and controls the mouse and keyboard, isn't available in Claude Desktop on Claude for Government. Two browser features are absent too: the built-in browser and Claude in Chrome. The app preview in Code remains available despite those gaps.